**Projection error band in a Claude cost search**

The error band on cost projections is wide in both directions: measured misses have run about 2× optimistic and 2.8× pessimistic. In an eval-driven search over Claude model tiers and effort levels, this band governs what the cost-plausibility screen may conclude when choosing tiers for the grid. A lone point estimate, one projected cost with no range around it, cannot establish that a tier's low-effort cell is unable to come in under the next tier down's medium-effort cell.